Only two parts of the Compliance API, Safety Cases and the Activity Feed, open to the key that an organization admin makes on the Claude Console's Admin keys page. Anyone planning to use it for Safety Cases should create it at a time when the Safety Cases API is available. This credential, which is also the one used for the Admin API, is the Console Admin API key.